Several lines scroll past after the developer of a board game café's table-booking gateway runs a token test, and she needs to know which of them gives the verdict. The test is `cma-server check-gateway` from self-hosted Claude Managed Agents, which sends an MCP gateway valid and invalid agent tokens.

The command prints one line for each request it sends, showing the gateway's answer. Those lines are the detail. The verdict takes one of two forms:

- **Pass:** a line that starts with `check-gateway: PASS`, and exit code `0`.
- **Fail:** a line that starts with `check-gateway:` and says what went wrong, and exit code `1`.

Both kinds of line begin with `check-gateway:`, so that prefix alone doesn't signal success. A person should look for `PASS`, and a script can branch on the exit code.